A dietitian who runs a small meal-planning practice photographs food packages and then retypes calories and fat by hand into her client spreadsheet. She wants the numbers to come out of the photos as fields a program can store.

The Claude API fits this because Claude's vision, its ability to read images, can be combined with tool use, where Claude responds by calling a custom tool that the developer defines. Together they extract structured data from an image. The Claude Cookbook recipe "Using vision with tools," published on May 15, 2024, demonstrates this in Python with the model `claude-opus-5-5`. It defines a tool named `print_nutrition_info`, sends a nutrition label image with a short prompt, and has Claude call the tool, so the values for calories, total fat, cholesterol, total carbohydrates and protein arrive as a JSON object.